A first-year analyst sees a negative figure in one row of a cash flow forecast, the row for money tied up in day-to-day operations. He assumes it is bad news for the company and asks a colleague whether the sign is wrong.

The row is the change in net working capital (NWC), and the `dcf-model` skill in the model-builder plugin of Anthropic's financial-services GitHub repository explains how to read it. The skill models the change in NWC as a percentage of the change in revenue, rather than of revenue itself, with a typical range of -2% to +2%. A negative number is a source of cash, called a working capital release. A positive number is a use of cash, called a working capital build. Since the skill subtracts the change in NWC when it builds unlevered free cash flow, the analyst's negative figure raises cash flow.